**Claude posted something about guests or shared workspaces in a Slack channel. I've fixed one of these before, so can I just apply the same fix?**

Not until you've compared the wording. Before Claude Tag replies in a Slack channel, it checks the channel for guests and for sharing across workspaces. The messages those checks post look alike, but each has a different cause and a different fix. Most are refusals, and one is only a notice on a reply that Claude goes on to give.

Match the exact message text before changing any setting. For example, "Claude doesn't respond in channels that include guests" comes from the guest setting being **Restrict**, while "Couldn't check this channel just now" is a brief failure that a retry usually clears.